**Survey Management tag**

Survey Management is a tag of the Zoom Accounts API with four operations, and each of them uses `GET`:

```http
GET /surveys
GET /surveys/{surveyId}
GET /surveys/{surveyId}/answers
GET /surveys/{surveyId}/instances
```

The first gets surveys (`getAccountSurveys`), the second gets survey info (`getSurveyInfo`), the third gets survey answers (`getSurveyAnswers`) and the fourth gets survey instances (`getSurveyInstancesInfo`). The tag is inventoried in the Accounts reference file of the Zoom plugin's rest-api skill, in Anthropic's knowledge-work-plugins repository.